Darnell builds internal tools on a Windows desktop and runs Claude Code inside an old WSL1 installation. He has a good USB microphone and wants to talk through bug reports rather than type them.

Claude Code's voice dictation, enabled with `/voice`, does this by transcribing speech into the prompt. Inside WSL it has an extra requirement: WSLg must be present. WSLg is included with WSL2 when installed from the Microsoft Store on Windows 10 or 11.

Darnell's WSL1 setup does not have WSLg. Where WSLg is not available, the fix is to run Claude Code in native Windows instead, where audio is recorded by a built-in native module. A teammate who has WSL2 from the Microsoft Store can dictate inside WSL. Both of them must authenticate with a Claude.ai account.